The `browser_toolset_20260801` toolset, which provides browser use for Claude, adds about 6,600 input tokens to a request when declared with its default members. By model, the estimate is about 6,670 on Claude Sonnet 5 and about 6,610 on the other supported models. Included in that overhead are the definitions of the member tools, meaning the individual tools in the toolset, and the tool use system prompt that the API adds to enable tool use.